Claude's supported image formats are JPEG, PNG, GIF and WebP. Their media types are `image/jpeg`, `image/png`, `image/gif` and `image/webp`, the kind of value given in the `media_type` field of a base64 image source on the Claude API. Animation is not supported: when an animated file is sent, only its first frame is used.